# Who does what when Claude is used through a vendor's product

Three parties take part when a company that uses Claude inside a software vendor's product seeks the data retention exemption or Enterprise Frontier Safeguards (EFS, in beta). The exemption lets Covered Models, the models that require data retention, run under the vendor's Legacy zero data retention (Legacy ZDR).

**The vendor starts the process.** It issues a link to the Verification Portal, Anthropic's site for applying to programs. That link expires after roughly an hour, so a company asks for a fresh one at the moment it is ready to apply.

**Anthropic decides.** Review can take several weeks, and the decision arrives by email. Meanwhile, the application's page in the portal gives the expected decision time and lists anything the applicant must answer or retry. Companies that intend to use EFS spend this period working toward the program requirements, which can take time to meet.

**The vendor activates the result.** For the exemption, the company accepts no terms. It reports its approval to the vendor, and the exemption takes effect once the vendor has moved the company's requests, a date the company learns by asking. The exemption applies only if the vendor has Legacy ZDR and has completed its own steps with Anthropic. For EFS, which the vendor must support, the company holds its own bucket and key and asks the vendor how to set them up. The vendor connects both and switches EFS on in its product. The company adds no cloud resources in the Claude Console for these requests.

**The company handles its direct traffic.** The same approval extends to requests that the company sends to Anthropic itself. It sets those up with the Finish setup steps on the main EFS apply page.